**Q: Is the profile I get from the regulatory-legal interview basically frozen, or does it get better over time? I'd love to avoid rerunning setup for every little tweak.**

The cold-start-interview skill of claude-for-legal's regulatory-legal plugin closes by saying that the practice profile, the config written from your answers, improves with use. Output that feels off usually points to a position to tune. For small changes you can say something like "update my playbook to prefer X" or "change my escalation threshold to Y", and the relevant skill writes the change. The skill's own claim about the payoff is: "Ten minutes of setup gets you a working profile. A month of use gets you one that reads like you wrote it yourself."